**Two things to watch that no storage event may tell you**

A check timestamp that no longer advances means Anthropic's daily check of your customer-owned storage bucket is reaching no result; see whether an IAM role granting Anthropic access was changed or removed. That timestamp is `status.last_checked_at`. Separately, the check can pass while just the IAM roles for Transcripts and Safety Cases are failing, so confirm that those objects appear in the bucket. In both situations you might miss `external_storage.failed` and `external_storage.recovered`, the beta Claude API organization webhook events.